**Q: My finance lead keeps asking whether our Claude spend in Microsoft Foundry is worth it. I'm new to this. What would we even measure?**

Anthropic's page for the webinar "Claude in Microsoft Foundry: control the cost, prove the value," scheduled for November 12, 2026, describes measuring ROI (return on investment) by connecting spend to outcomes. The example outcomes differ by type of use. For API workloads, Anthropic names cost per completed task. For developer teams, it names commits and pull requests. These are given as examples of outcomes, and the method is to tie what was spent on Claude to results of that kind.